**What `<frontend_aesthetics>` tells Claude to stay away from**

The `<frontend_aesthetics>` sample system prompt, which Anthropic suggests for frontend work with models such as Claude Opus 4.5 and Claude Opus 4.6, contains a four-item list of traits that mark a design as generically AI-generated. The items concern fonts, color, layout and character:

```text
Avoid generic AI-generated aesthetics:
- Overused font families (Inter, Roboto, Arial, system fonts)
- Clichéd color schemes (particularly purple gradients on white backgrounds)
- Predictable layouts and component patterns
- Cookie-cutter design that lacks context-specific character
```